**Q: Do I need a paid plan for Claude to work with my Android apps? And is it built-in apps only?**

Using Claude with Android apps is supported on all Claude plans, and it works with both native and third-party apps. The categories include messaging, email, calendar, alarms, timers, location services and maps.

Two features have plan restrictions. Health Connect, Android's central platform for health and fitness data, is in beta on Pro, Max and Ultra plans only, and it also requires Android 14 or later and a user in the US. The location tool, which uses your device's position for nearby suggestions, isn't accessible to members of Team or Enterprise plans at this time.